Sometimes a job ends with nothing left to report, because its last lines already went to Claude in a result marked `"running"`. The call is still open at that point, so the application closes it with a brief statement:

```json
{
  "type": "tool_result",
  "tool_use_id": "toolu_01",
  "content": "Job 12 has finished."
}
```

This block is the final result of an async tool call on the Claude Messages API, and it needs no `status`. The API would also take a `completed` result without `content`, with the risk that Claude calls `wait`, its tool for pausing until a result arrives, expecting further output.